A theater company's production assistant draws on a PDF lighting manual, plain-text rehearsal notes and a cue sheet. Before building the evidence panel, the developer needs to predict how each file will be divided, because a cue such as "LX 14, go on door slam" should stay whole.

In the citations feature of the Claude API, chunking, the division that sets the smallest citable unit, depends on document type:

- PDFs: the API extracts the text and chunks it into sentences. Images in the PDF can't be cited.
- Plain text documents: the API chunks the content into sentences.
- Custom content documents: the API uses the supplied content blocks as they are, with no further chunking.

The manual and the notes can be sent as they are. The cue sheet belongs in a custom content document with one block per cue. All three documents need `citations.enabled=true`.